**"Answer in French" stopped applying after the history was condensed**

At turn 8 of a `claude-mythos-5-1` chat, an application tells Claude to answer in French and sets an effort level for later work. At turn 30 the Claude API compacts the history, meaning it writes a summary that replaces older messages (beta header `compact-2026-09-04`). Neither setting is in force afterward, because turn 8 fell inside the summarized range. The remedy is to send both again in a fresh system entry, which also works for tool changes. The entry type involved is the mid-conversation system message, a `role: "system"` item within `messages`.